The Eulerian Marketing Platform MCP, listed on the Claude marketplace as a direct link between Claude and a Eulerian Technologies account, includes an Audiences area. With it, Claude can build, search and manage audience segments as well as external segments. The listing adds four further abilities: configuring the audience engine, running saved queries, syncing partner segments, and managing server-side user data workflows.